The out-of-bounds indexing row in the mapping table of the Claude Code Migration Kit's RULEBOOK.md template lists three things a source language may do on a bad index: raise, return a sentinel, or exhibit undefined behavior (UB). The advice is to replicate the source language's behavior explicitly in the target. The row also carries a warning that a target which silently returns undefined where the original raises is "a defect factory."